**After reverting our MCP tunnel (Claude Enterprise) to its previous certificate authority, the newer one looks like dead weight. Is it safe to treat it as unused?**

It may still be in use. After you go back to the old certificate authority (CA), a proxy might still serve a certificate from the new CA, and that includes a proxy on an added host. Revoking the new CA would make requests fail immediately on any install that still uses it.

When a proxy might still serve such a certificate, pick one of two options before anything is revoked. Add the new CA's fingerprint to your list of CAs in use, which keeps the Owner from revoking it. Alternatively, first finish going back to the old CA on each host. For research preview tunnels, these instructions require release 3.0.0 or later.